**Must Python code use Boto3 to reach Claude on Bedrock?**

*I was told Bedrock means Boto3 and hand-built JSON bodies. I'd much prefer `messages.create`. We want the US-routed Opus 4.6.*

Boto3 is one option, but Anthropic's Python SDK has its own client for Amazon Bedrock's `bedrock-runtime` endpoint, `AnthropicBedrock`:

```python
from anthropic import AnthropicBedrock

client = AnthropicBedrock(aws_region="us-west-2")

message = client.messages.create(
    model="us.anthropic.claude-opus-4-6-v1",
    max_tokens=256,
    messages=[{"role": "user", "content": "Hello, world"}],
)
```

The `us.` prefix selects the US regional endpoint (CRIS), and `us-west-2` is a region that it covers.

Install with `pip install -U "anthropic[bedrock]<2"` and keep that pin. The latest SDK version sends API version `2026-10-21` by default. Models numbered 4.6 or lower, Claude Opus 4.6 included, don't support it on Bedrock and can answer with a 400 error.